A finance assistant has a spreadsheet pairing blockchain addresses with the names of vendors and customers, and she wants those names to appear in TRES without entering each one by hand.

The `tres-import-contacts` skill in the TRES Finance plugin for Claude Code imports labeled contacts into TRES from a CSV or XLSX file. The file uses these headers:

```
Contact Name,Contact Address,Contact Tag
```

The skill parses the file, validates its rows and previews the imports. It then applies `setCustomAccountName` / `setCustomAccountNameLabelTags` in batches, with progress and failure reporting. The assistant checks that her columns carry those three headers, looks over the preview, and reads the failure reporting to see what did not go through.